Who is asking, what cap do they have now, and how much have they spent this period? A reviewer handling a Claude Enterprise member's request for more spend needs those three answers, and the pending request already contains them, so a second call to fetch the member's limit can be skipped. In the Spend Limits API, the requester is given by `actor.user_id`. The current effective cap (`amount`) and the spend so far (`period_to_date_spend`) sit inside a live object on the request named `spend_summary`.